**Decision guide: wiring each backend method in a commerce-agents project**

Under the `/scaffold-commerce-agent` command of the commerce-builder plugin (`anthropics/commerce-agents`), the backend is written first, with one method per business system. The state of the system decides what the method does.

*The business has no such system.* Turn its config switch off. On `ShoppingAgentConfig` the switches are `enable_cart`, `enable_orders`, `enable_policies` and `enable_fulfillment`; on `MerchantAgentConfig` they are `enable_listing_edits`, `enable_inventory`, `enable_pricing` and `enable_campaigns`. With the switch off, that system's tools and prompt lines disappear on every path. The method raises `NotImplementedError` so that nothing calls it by accident.

*The system exists but is not wired yet.* Leave the switch on. A shopping method raises, and the executor replies that the tool is temporarily unavailable. A merchant method raises `ChangeNotApplicable` and names the system.

*The system is live or sandbox and its flow is indexed.* The method calls the system.

*The system is live but its flow is not indexed.* Reads go to the system, while merchant `stage_*` methods raise `ChangeNotApplicable`.

*There is a data export and no systems at all.* Model the backend on `MockRetail` and `MockRetailMerchant`, loading the export in the place where they load `examples/demo_common/storefront_fixtures.py` or `merchant_fixtures.py`. Index only the flows the data can support, and record the backend as "fixture-backed".

A flow left out of the v1 index waits in `skills/_staged/`. The loader, `load_skills` in `commerce-common/commerce_common/skills.py`, reads only direct children of the skills directory and so passes over it, until `/add-commerce-flow` moves the flow up again.